**Cleaning up previews after an error or interruption**

If a turn in Claude Managed Agents (beta) errors or is interrupted, the final `agent.message` might never be delivered, leaving a half-built text preview open. One event still arrives and marks the end of deltas for the request: `span.model_request_end`. Use it to drop leftovers. Deciding when to stop reading the session-level stream is a different question, answered by `session.status_idle`. The Python SDK loop below uses `previews`, a dictionary of unreconciled snapshots.

```python
for event in stream:
    if event.type == "span.model_request_end":
        previews.clear()
    elif event.type == "session.status_idle":
        break
```